In the Claude Academy course AI Fluency for pK–12 Educators, the final Course Quiz tests a set of ideas that the course calls the 4Ds. The questions look at each of the 4Ds in practical terms, covering how each one appears in everyday situations in classrooms and schools. This is one of several topics within the 8-question quiz.